A platform engineer is scripting the setup that lets her company's CI jobs get Anthropic access tokens from their external OIDC identity. Her error handler covers the 400 for a bad reference and the 409 for a duplicate name, and she wants to know what else the creation call can send back.

The call is the Claude API's Create Federation Rule endpoint, `POST /v1/organizations/federation_rules`. A federation rule is an authorization rule that binds an external OIDC identity to Anthropic and mints OAuth access tokens for a target service account. This endpoint lists one error code of its own: `sandbox_egress_restricted`, returned with HTTP status 403. The code arrives as the value of `error.details.error_code` in the response body, so her handler should read that field when a 403 comes back. The API's general HTTP errors can also occur, and the script needs a fallback branch for them.